# Questions and answers: using an ID for Claude's age check

**Why is Claude asking me to verify my age?**
Anthropic has detected signals that you may be under 18. When that happens on Claude, its consumer product, you are asked to verify your age.

**Can I skip the check and keep using Claude?**
No. Once the request has been made, verification has to come before you can continue using Claude.

**How does ID verification work?**
ID verification is one of the accepted ways to confirm that you are 18 or over, though available options may vary. You photograph an identity document and upload the picture from your device. A passport, a driving license or a national ID card are typical examples.

**Will any ID be accepted?**
Not necessarily. Which documents qualify depends on the country and on the provider handling your check, which is either Yoti or Persona. Yoti publishes a full list of the documents it supports at https://developers.yoti.com/identity-verification/supported-documents.

**Are those providers audited?**
Yes. Yoti and Persona both undergo independent audits for compliance with the SOC2 standard.

**Does Anthropic end up with a copy of my passport?**
It does not. Anthropic stores neither your ID nor your image.

**Does Anthropic keep anything from the check?**
Anthropic holds on to the result, along with details about the check. Those details can include the method used, such as the fact that you verified with an ID.